An engineer starting an on-call shift is given two kinds of priorities in the weekly handoff. One is a short list of 1–3 likely causes of a page, each explained and linked to its pattern through a tag in `lessons.md` or a reference file. The other is exactly one open item, the highest-priority one, shown with where it stands and what to do next. The `handoff` skill of Anthropic's On-Call Kit (anthropics/oncall-kit) has Claude put these under the headings "Watch this week" and "Start here".